A travel-itinerary startup notices that its Claude Managed Agents planner now holds the wrong seat preference for a customer. An engineer fetches the note again and again, hoping to see yesterday's wording, and gets the same current text each time.

That is the defined behavior. In a Managed Agents memory store (public beta), where an agent's text files persist across sessions, `memories.retrieve` always returns the current head, meaning the latest state of the memory. Earlier states are held as memory versions, immutable `memver_...` snapshots created on each change, and they have their own endpoints under `client.beta.memory_stores.memory_versions`.

The Python SDK code below contrasts the two:

```python
# Latest state only
mem = client.beta.memory_stores.memories.retrieve(memory_id, memory_store_id=store.id)
print(mem.content)

# History
for v in client.beta.memory_stores.memory_versions.list(
    store.id, memory_id=mem.id, view="full"
):
    print(v.id, v.content)
```